# Troubleshooting: a Message Batch shows zero successes and no results URL

**Product:** Claude API, Message Batches API (`POST /v1/messages/batches`)

**Symptom.** A batch of 200 requests has been running for some time, and its `MessageBatch` object contains these values:

```json
{
  "processing_status": "in_progress",
  "ended_at": null,
  "request_counts": {
    "canceled": 0,
    "errored": 0,
    "expired": 0,
    "processing": 200,
    "succeeded": 0
  },
  "results_url": null
}
```

**Cause.** These values are normal for a batch that has not finished, and batches can take up to 24 hours to complete. The `request_counts` field tallies requests by status. Each request starts as `processing` and moves to another status only once processing of the entire batch ends. Until that point `succeeded`, `errored`, `canceled` and `expired` all read zero, so they cannot serve as a progress indicator. The five counts always add up to the total number of requests, which is 200 here.

**What to check.** Read `processing_status`, whose possible values are `"in_progress"`, `"canceling"` and `"ended"`. The null in `ended_at` tells the same story, as that RFC 3339 timestamp is specified only when processing ends. The end arrives when each request has succeeded, errored, been canceled or expired. The `results_url` field follows the same condition and gives the URL of a `.jsonl` results file only after processing ends.

**Related symptom: answers attached to the wrong inputs.** Code that pairs the first line of the results file with the first request can mismatch records, because results are not guaranteed to follow request order. Match each result to its request with `custom_id`, the developer-provided ID that must be unique within the batch.